One month separated the announcement from the cutoff. On October 30, 2026, Anthropic said that a particular Claude API combination would begin returning an error after a removal set for November 30, 2026: the model ID `claude-opus-4-8` together with `speed: "fast"`. That setting requests fast mode, which was deprecated for Claude Opus 4.8 in the same notice. Claude Opus 5.5 was given as the model for continued fast mode use.